Status `400` lacking an error code tells a Claude Tag API caller one of two things: the input is invalid, or the operation doesn't apply to the channel, workspace, Bundle, or organization in question. The error message names what needs correcting. In requests about a Claude Tag Bundle, examples of invalid input are a repository entry that matches none of the accepted repository entry forms, a plugins request with an unknown field, and an added plugin entry that isn't a plugin ID. The API is in beta for Claude Enterprise organizations.